**Design note: optional cases in a Claude Messages API stream handler**

Our handler consumes streamed Messages as server-sent events. It dispatches on the `type` field in each event's JSON data, which matches the SSE event name. An event sent as `event: message_stop`, for instance, has `message_stop` as its `type`.

The base sequence is `message_start` with empty `content`, then the content blocks, then at least one `message_delta` with top-level Message changes, and finally `message_stop`. Three situations need additional handling.

**The `thinking-binding-controls-2026-08-01` beta header.** With this header on the request, the `Message` object in `message_start` also includes an `input_transformations` array. The handler records it there but cannot treat it as the last word. When a server-side fallback happens mid-stream, the last `message_delta` event delivers the array a second time, holding the entries of the serving model.

**Blocks without deltas.** A server-side fallback puts a `fallback` block at every model boundary, and that block comes complete, with no `content_block_delta` events. Server tool results such as `web_search_tool_result` behave the same way. So do `redacted_thinking` blocks, except when token estimates were requested. The handler accepts a stop event directly after a start event.

**Resumable Messages (beta).** On requests that enable this feature, `content_block_stop` may carry `incomplete: true`. Such a block does not belong to the final `content`, so the handler leaves it out of the assembled message. It makes no attempt to parse that block's tool input, and it does not hold up processing for a thinking signature.